Sessions in the cloud let Team and Enterprise members run Claude Cowork tasks on Anthropic's infrastructure instead of on their own machines. As a result, work continues across desktop, web, and mobile. Scheduled tasks also run when the laptop is closed and no device is online. The alternative is a local session, in which Claude works on the user's computer.